**Pricing with Anthropic went live this morning, yet the HIPAA card is missing. Did something break?**

Probably not yet. On Claude Models on Google Cloud (Anthropic managed), the **HIPAA compliance** card in the Claude Console depends on your organization having active negotiated pricing with Anthropic, and it can take a day or more to appear after that pricing takes effect.

While you wait, confirm the other two requirements: the organization has no zero data retention (ZDR) arrangement, and you open the Claude Console with `roles/claude.admin`. If the card still doesn't show, or the organization doesn't qualify, contact your Anthropic account representative or the Anthropic sales team at `claude.com/contact-sales`. Remember that enabling HIPAA readiness from that card is permanent.